LOINC code `8480-6` identifies systolic blood pressure in the sample FHIR R4 Observation from the `fhir-developer` skill of Anthropic's Claude for Healthcare plugin. It appears in the Observation's `code` element under the system `http://loinc.org`. The measured value sits in `valueQuantity`, where the unit is written `mmHg` and its coded form is `mm[Hg]` from the system `http://unitsofmeasure.org`:

```json
"code": {"coding": [{"system": "http://loinc.org", "code": "8480-6", "display": "Systolic blood pressure"}]},
"valueQuantity": {"value": 120, "unit": "mmHg", "system": "http://unitsofmeasure.org", "code": "mm[Hg]"}
```